`ID` and `Version` in `anthropic.BetaManagedAgentsAgentParams` tell a Claude Managed Agents session exactly which agent version to run on. A Go program takes both values from the result of `client.Beta.Agents.New`, an agent that is reusable and versioned. The struct goes in the `OfBetaManagedAgentsAgent` variant of the session's `Agent` field, named `OfBetaManagedAgentsAgents` in Go SDK 2.16.0 and earlier.

```go
&anthropic.BetaManagedAgentsAgentParams{
    ID:      agent.ID,
    Version: anthropic.Int(agent.Version),
}
```